**Sessions that predate capture**

Activity on users' machines from before capture began for a Claude Enterprise organization is handled in two ways by the Compliance API. Sessions that had already finished never appear in the local session list, since a listing requires one or more captured calls to the Claude API. Sessions that were in progress do appear, dated from the first call that was captured, and that time is reported as `created_at`. Appearing in the list does not guarantee full content: Anthropic's data-handling policies, for example, can leave individual messages marked unavailable.